In many environments the first build of a project that uses the Anthropic Java SDK takes long enough to be moved to the background, and whoever started it ends up stuck in a polling loop. For that reason, do not spend a build on a throwaway reflection program whose only job is listing the SDK's members. Write the real Claude API code straight away, using names taken from `javap -classpath <jar> com.anthropic.models....` or from a `jar tf` listing. Any mistaken member then shows up at compile time as `cannot find symbol`.